Batches of desktop actions are a problem for an agent loop that executes one action, returns its result to the Claude API and only then continues. Claude's computer use toolset (`computer_toolset_20260801`) often produces several member `tool_use` blocks in a turn, which such a loop can't handle in a single round trip. The request can cap this at no more than one member block per turn. To do so, give `disable_parallel_tool_use` the value `true`, placing it within `tool_choice`.